Applying a change with no gap to a Claude Enterprise MCP tunnel on Docker Compose means running a second Compose project next to the first, and it has four prerequisites. All of them must be true:

- The tunnel is below its tunnel client limit.
- `docker-compose.yaml` defines no service other than `setup`, `mcp-proxy` and `tunnel-client`.
- That file contains no `name`, `networks`, `ports`, `container_name` or named volume.
- The MCP servers don't use the first project's Docker network.

When even one prerequisite is not met, deploy the change the standard way and accept a gap in service.